**What belongs in the default branch of my `action` switch?**

*I handle the five known `action` values for Security posture attestations. For anything else I currently drop the event. Fine?*

Dropping it loses data. A consumer of Security posture activities in the Compliance API's Activity Feed may see values of `action`, `control`, or another field beyond the documented ones, and it should pass them through. Fields that you did not expect should be ignored, so that they never stop processing.

```python
KNOWN = {"attested", "changed", "renewed", "cleared", "lapsed"}

action = activity.get("action")
row = {
    "control": activity.get("control"),
    "action": action,
    "known_action": action in KNOWN,
}
```

This Python snippet keeps the event whichever value arrives. It also stores `control` untouched: that field identifies the security control, as in `oauth_conditional_access`, and is to be treated as an opaque string.